**Q: My understanding is that every deal on the slide from S&P Global's funding-digest skill can be clicked through to Capital IQ. Is that right?**

Yes. The funding-digest skill, part of the partner-built S&P Global plugin in Anthropic's anthropics/financial-services repository, links each deal back to its Capital IQ profile for quick drill-down. Those deal links are one of three things the skill lists for its slide. The other two are the key takeaways from recent funding rounds and valuation data. All of it fits on a single PowerPoint slide built from S&P Global Capital IQ data, and a reader who wants more detail on one deal follows its link to the profile.